**Design note: the routing switch for customers leaving Enterprise Frontier Safeguards**

*Context.* Our platform on Claude Platform sends each customer's Claude API requests through a workspace chosen by a routing table. Every request also carries the ID of the customer's user profile. When a customer leaves Enterprise Frontier Safeguards (EFS), the routing entry changes and the user profile ID keeps being sent.

*Destinations.* The table supports two targets:

| Customer's next state | Workspace | Eligibility mark on the user profile |
|---|---|---|
| No EFS, no zero data retention (ZDR) | The workspace without EFS | Removed after the move |
| ZDR | The workspace for ZDR traffic, unless the rules for stopping ZDR apply | Kept |

The second row keeps the mark because a single mark covers EFS and ZDR. For that customer, the routing change is the whole job.

*What changes for the customer's data.* The workspace without EFS has storage, retention and Anthropic Human Review settings of its own, and it applies them to the traffic it receives. It uses neither the customer's own bucket nor their key. A customer-held bucket and any key are not carried along by the switch, and they remain attached to the customer's linked workspace.

*Gates before the switch.* The tool blocks the change until an operator confirms two things:

1. The operator has checked how customers without EFS are served. Rerouting is no guarantee of service, since the workspace without EFS can also refuse the customer's requests once their approval ends.
2. The customer has been asked about the move, if they hold their own bucket.